**Avoiding repeated words after a resume**

A bedtime-story app shows Claude's text on screen as it arrives and reads it aloud. On long stories, listeners sometimes hear a passage start over after a short pause.

The repeat comes from how Resumable Messages, a Claude Platform beta (header `resumption-2026-10-08`), continues a turn. The stream of the resuming request sends the incomplete block again from its start. Each `content_block_delta` says whether its output is old: `replayed` is `true` when the paused response already returned that output, and `false` when it is new.

```sse
event: content_block_delta
data: {"type": "content_block_delta", "index": 0, "replayed": true, "delta": {"type": "text_delta", "text": "The fox cre"}}

event: content_block_delta
data: {"type": "content_block_delta", "index": 0, "replayed": false, "delta": {"type": "text_delta", "text": "pt home"}}
```

The display skips the first delta if it already showed "The fox cre". The stored block is still built from both deltas.